`permissions.blockReadsOutsideWorkingDirectories` (Claude Code v2.1.257 or later) blocks sandboxed commands from your home directory and re-opens global git configuration files to them, with each file judged on its own. If a configuration file sits somewhere a sandboxed command can write, either directly or by way of a symlink, Claude Code doesn't re-open the files that it names. One platform caveat applies to Linux and WSL2: a configuration file that is itself a symlink can remain unreadable at its own path, in which case `git` runs without that file.